**`summary.json`, `results.jsonl`, `traces/` and `change.*` as report inputs**

`summary.json`, `results.jsonl`, `traces/` and `change.*` are written during each round of the claude-api skill's `/claude-api hillclimb` eval loop. The report builder, whether `build-report.mjs` or `build-report-lite.mjs`, reads exactly these files to generate its HTML. Since the round has already put them in the flow directory, `.claude/hillclimb/<flow>/`, building the report requires no additional data to be produced.